# Questions and answers: validating a Claude Code plugin before publishing

**Which check fits a plugin published through the author's own marketplace?**

After adding `.claude-plugin/marketplace.json`, the file that lists the plugin, open a shell in the repository and run:

```bash
claude plugin validate .
```

Do this before pushing. An author's own marketplace has no submission form, so the plugin is published once the file is in the repository.

**Which check fits a submission to Anthropic's directory?**

The same command with a profile flag, pointed at the plugin directory:

```bash
claude plugin validate ./your-plugin --profile directory
```

It surfaces problems that would cause the directory, the catalog people browse on claude.ai and in Cowork, to refuse the submission.

**Does the directory profile work in every Claude Code version?**

No. `--profile directory` is available from Claude Code v2.1.305 onward.

**Does a clean directory-profile run cover everything the directory checks?**

It covers a subset. The plugin pre-submission checklist on claude.com is a separate step that authors should also complete.

**Once the plugin passes, can it be submitted to `claude-plugins-official` from the same portal?**

It can't. The developer portal at claude.ai/directory/manage handles submissions to Anthropic's directory. Anthropic's official marketplace, `claude-plugins-official`, does not accept submissions through that portal.

**How do the two commands compare at a glance?**

`claude plugin validate .` is run inside the repository that holds the marketplace file, ahead of a push. `claude plugin validate ./your-plugin --profile directory` is run against the plugin directory, ahead of a portal submission, and is followed by the checklist.